**`evaluated_permission` on `agent.custom_tool_use` events**

`evaluated_permission` is the value that a developer's app checks on each `agent.custom_tool_use` event when a custom tool in Claude Managed Agents uses auto mode, a beta feature in which the server judges every tool call. The app still runs the tool, so the check has to come before execution. Each value calls for a different action:

| `evaluated_permission` | What the app does |
|---|---|
| `allow` | Runs the call |
| `ask` | Asks for approval |
| `deny` | Skips the call |